**Q: My Claude Code cloud setup script pulls a CLI from our private npm registry. How do I pass it the token?**

In a Claude Code cloud environment, add a network secret for the host the command calls, then put `with-network-secrets` before that command in the setup script, which is the Bash script that runs before Claude Code launches. Commands that honor `HTTPS_PROXY`, such as `npm` and `curl`, get the secret on their HTTPS requests to that host. A few hosts never receive a secret, and `registry.npmjs.org` is one example.

Be careful about what you prefix. The command and every program it starts, including a package's install scripts, can send requests using any of the environment's network secrets, and they can also use the session's GitHub access.